`scheduled_task_id` is a field on remote sessions in Anthropic's Compliance API that identifies the scheduled task whose run started the session. It applies to Cowork scheduled tasks that run in the cloud: those runs appear as remote sessions, and each has the same owner as its task. The field is part of the session metadata returned by the list endpoint of the remote session family.